Agents for Amazon Bedrock, a feature in preview in September 2023 that can orchestrate and perform API calls using AWS Lambda functions, was illustrated by Anthropic with a shopping example. Anthropic described an e-commerce app offering a chat assistant built with Claude. With the feature, the assistant can do more than query product inventory: it can help customers update their orders, make exchanges, and look up relevant user manuals.